# Worked example: why a self-hosted sandbox refuses work

A developer has adopted the claude-quickstarts version of the self-hosted sandbox examples for Claude Managed Agents, Anthropic's hosted runtime for stateful, tool-using agents. In these examples the environment is a work queue from which the developer's own compute claims sessions. The developer runs two providers, Modal and Cloudflare containers, and sees refusals on both.

**On `cloudflare-containers/`, every work item is refused.** This is the intended behavior until one setting is made. The example cannot yet avoid passing the environment key, the key minted for the environment in the Console, into the container. It therefore accepts no work while `ALLOW_ENVIRONMENT_KEY_IN_SANDBOX` is unset. The developer reads the directory's README, which states when that trade is acceptable, before deciding whether to set the variable.

**On `modal/`, a work item is refused.** A different rule applies here. The Modal sandbox no longer holds the environment key, and the same is true on Daytona and Vercel. Every sandbox on these three providers gets a per-session secret instead, and a work item that shows up without one is rejected. The developer checks whether the refused item carried a secret.

**The SDK version also gets checked.** Per-session secrets arrived in SDK version 0.124, and the move to claude-quickstarts raised the minimum from 0.97 to 0.124 for `@anthropic-ai/sdk` and `anthropic` alike. A project still on 0.97 is below the floor that the quickstart examples require.